**I have a long, unsorted list of metrics for support ticket routing with Claude. Is there a sensible way to group them?**

Sort them into two piles. The first holds standard criteria for routing done by an LLM (large language model) such as Claude: classification consistency, adaptation speed, multilingual handling, edge case handling, bias mitigation, prompt efficiency, and explainability score.

The second holds common criteria that might be useful whether or not an LLM is involved: routing accuracy, time-to-assignment, rerouting rate, first-contact resolution rate, average handling time, customer satisfaction scores, escalation rate, agent productivity, self-service deflection rate, and cost per ticket.

For example, rating the quality of Claude's routing explanations belongs in the LLM pile, while counting reassigned tickets goes in the general one.